A woodworking teacher filmed a lesson on cutting dovetail joints, and a dust extractor hummed through the whole take. The close-ups of his chisel work came out well, so before cleaning up the sound he wants to know whether doing so will alter the footage. The video is in his MegaScenes library.

The Claude marketplace listing for the Voice Cleaner plugin answers this directly: "In a video the picture stays exactly the same and only the sound track is replaced." Voice Cleaner removes background noise from the speech in an audio or video file taken from a MegaScenes library, then saves the cleaned copy back to that library. For his lesson, the shots of the joints would look just as he filmed them, while the sound track would be swapped for one with the background noise removed from his speech.